# Recipe: sending a request twice from one middleware (Anthropic PHP SDK)

**Purpose.** Inspect the first response from the Claude API and, when the application's own rule says so, send a follow-up. Middleware, the code that wraps each HTTP request of the client, is the place for it.

**How `$next` permits this.** The closure `$next` runs whatever remains of the chain and sends the request. A single call forwards it, no call means the middleware supplies its own response (a cached one, for instance), and repeated calls send follow-ups such as a custom retry.

```php
use Anthropic\RequestOptions;
use Psr\Http\Message\RequestInterface;
use Psr\Http\Message\ResponseInterface;

$resend = function (
    RequestInterface $request,
    \Closure $next,
    ?RequestOptions $options = null
): ResponseInterface {
    $response = $next($request);

    if (shouldResend($response)) { // your own function
        return $next($request->withHeader('my-header', 'value'));
    }

    return $response;
};

$client = new Client(requestOptions: ['middleware' => [$resend]]);
```

**Credentials.** The second call needs no extra authentication work. Within the innermost `$next`, the SDK refreshes access tokens and signs or authorizes requests to cloud platforms. The modified request is signed after the header change, and each call to `$next` signs again.

**Options.** `$options` is the request's `Anthropic\RequestOptions`, combining client-level and call-level settings, and it exposes values such as `fallbackState`. Do not store a "resent" flag on it. The object is shared by every middleware and every retry, and is meant to be read only. The SDK always fills the third parameter, so that position cannot serve another purpose.

**Bodies.** If `shouldResend()` reads the body of a response that is then returned, rewind the body or return `$response->withBody(...)` with a new one, because the SDK has yet to decode it. Streaming bodies cannot be rewound and must pass through unread.